Whatever an account connected to Claude Tag can reach is open to every member of the channels where that connector applies, because anyone in those channels can use the connected service through Claude. If an admin entered a personal login, the admin's own access would be shared in that way. The rule that follows is to always create and connect a dedicated account for Claude instead, with an address like `claude@yourcompany.example.com`.